"We got the error, so we only need an error handler," concluded the developer of a ski-resort trip assistant after one experiment on Claude Opus 5.5. He had altered `system` in a conversation containing a thinking block and resent it with the beta header `thinking-binding-controls-2026-08-01` and `prefix_mismatch_behavior` unset.

He read the response correctly. The altered prompt fails the Claude API's prefix check, which compares what precedes a thinking block with what preceded it originally. A 400 error saying `bound to a different conversation` is the error case. A 200 response with `thinking_mismatch_allowed` entries in `input_transformations` is the no-error case, where each entry names a failing block that reached Claude.

His conclusion overreaches, because the result promises nothing about later requests. With the setting unset, code should catch the 400 error and also watch those entries. Sending `"error"` on every request instead makes each failure a 400 error.